**More tools, better agent?**

*My instinct is to switch on every prebuilt tool in Claude Managed Agents so the agent is never missing anything. How do I enable them, and is that a good default?*

Enabling them takes one entry in the agent's `tools` list: the tool type `agent_toolset_20260401`. In Claude Managed Agents (beta), that type turns on the prebuilt agent tools, which include bash, file operations, web search and more.

Leaving everything on is not the recommended approach, though. Give an agent only the tools it needs. An agent whose job is writing a short Python script, for example, doesn't use the web, so web search and web fetch can be disabled for it through the toolset's per-tool configuration.